Everyone else on the board-game rules assistant works on Macs, and the team's onboarding note says to run an install script through `sh`. Callum, the newest member, has a Windows PC and isn't sure where that command belongs.

A Windows developer can install the `ant` CLI, Claude Platform's command-line tool, inside Windows Subsystem for Linux (WSL). In a WSL terminal he runs the curl install command and then signs in:

```bash
curl -fsSL https://platform.claude.com/install/ant.sh | sh
ant auth login
```

One condition comes with this route. If he signs in with the CLI inside WSL, he has to run his code inside WSL as well, so that the code finds the sign-in. For Callum that means launching the rules assistant from the WSL terminal rather than from the Windows side. There the Anthropic SDK uses his credentials automatically unless `ANTHROPIC_API_KEY` is set.